**Does Claude Code's `disableSideloadFlags` only watch CLI flags? I'm thinking about plugin folders coming from environment variables or an Agent SDK app.**

It covers two more sources of plugin folders beyond flags such as `--plugin-dir`, and they fail differently.

When this managed setting is on and the `CLAUDE_CODE_PLUGIN_DIRS` environment variable names a plugin folder, Claude Code exits at startup. The error names the variable and tells the user to unset it. This requires Claude Code v2.1.280 or later.

When an Agent SDK application passes plugin folders to `reloadPlugins()` in the `addPlugins` option, that call fails with an error. The session itself doesn't end; it keeps running with the plugins it already had. This requires Claude Code v2.1.301 or later.